Accepting the terms, connecting a bucket for safety data and creating workspaces are tasks that a company serving Claude to customers completes a single time. Together they form the standard organization setup for offering Enterprise Frontier Safeguards (EFS) to customers, which is in beta. Companies on Claude Models on Google Cloud (Google managed) or Amazon Bedrock follow the setup steps for their own platform.